# Worked example: a multi-language build environment

A team wants one Claude Managed Agents (beta) cloud environment, the configuration behind each session's sandbox, with Python, Node.js and Go tools preinstalled under `limited` networking. In the Python SDK:

```python
environment = client.beta.environments.create(
    name="polyglot-build",
    config={
        "type": "cloud",
        "packages": {
            "pip": ["sqlalchemy==2.0.30"],
            "npm": ["express@4.18.0"],
            "go": ["golang.org/x/tools/cmd/goimports@latest"],
        },
        "networking": {"type": "limited", "allow_package_managers": True},
    },
)
```

Because `packages` is present, `allow_package_managers` has to be `true`. Naming registries in `allowed_hosts` instead would still draw a 400 error.

The switch covers what these installs use: `pypi.org` and `files.pythonhosted.org` for Python, `registry.npmjs.org`, `registry.yarnpkg.com` and `nodejs.org` for Node.js, and `proxy.golang.org` and `sum.golang.org` for Go. It also opens hosts the team never requested:

* **Rust:** `crates.io`, `index.crates.io`, `static.crates.io`, `static.rust-lang.org`
* **Java:** `repo1.maven.org`, `repo.maven.apache.org`, `services.gradle.org`, `plugins.gradle.org`, `plugins-artifacts.gradle.org`
* **Ruby and PHP:** `rubygems.org`, `index.rubygems.org`, `packagist.org`, `repo.packagist.org`
* **Ubuntu apt:** `archive.ubuntu.com`, `security.ubuntu.com`, `ppa.launchpad.net`
* **Code:** `github.com`, `api.github.com`, `codeload.github.com`, `raw.githubusercontent.com`, `objects.githubusercontent.com`, `release-assets.githubusercontent.com`, `gitlab.com`, `bitbucket.org`
* **Containers:** `registry-1.docker.io`, `auth.docker.io`, `production.cloudflare.docker.com`, `download.docker.com`, `ghcr.io`

Go services and sites behave more narrowly than the rest. Under `limited` networking, `proxy.golang.org`, `goproxy.io` and `go.dev` accept only some `GET` and `HEAD` requests, even when listed in `allowed_hosts`.

The agent will read untrusted repository files, where a prompt injection (planted instructions) could copy files out through an allowed host. Fetched web content and third-party tool output carry the same risk. An environment without `packages` would keep the switch `false` and list only needed hosts. That route is closed here, so the team sets the `bash` tool's permission policy to `always_ask`, with `auto` as the alternative.